Two engineers at an architecture firm are planning two tool servers. One reads drawing files on each designer's disk. The other only queries a cloud project-tracking API. They disagree about whether both should ship as installable packages.

The `build-mcpb` skill in Anthropic's mcp-server-dev plugin gives a test. MCPB, a local MCP server packaged with its runtime, is for servers that must run on the user's machine: reading local files, driving a desktop app, talking to localhost services or calling OS-level APIs. The drawing reader fits. The tracker server does not, because when a server only hits cloud APIs the skill says a remote HTTP server is almost certainly the better choice, and it refers to the `build-mcp-server` skill for that. Its reasoning is cost: "Don't pay the MCPB packaging tax for something that could be a URL."